# Strings to search for in a codebase that is adopting Claude Haiku 5.5

Several incompatibilities between Claude Haiku 4.5 code and Claude Haiku 5.5 leave a literal string behind. This shell command finds most of them:

```bash
grep -rnE 'budget_tokens|temperature|top_p|top_k|computer_20250124' src/
```

| Match | What Claude Haiku 5.5 does | Edit |
| --- | --- | --- |
| `budget_tokens` | Returns an error, because manual extended thinking is unsupported | Move to adaptive thinking, which is the default and lets the model decide when and how much to think |
| `temperature`, `top_p`, `top_k` | Can return an error | Leave all three sampling parameters out |
| `computer_20250124` | Returns an error | Substitute `computer_toolset_20260801`; on Amazon Bedrock, `computer_20251124` works as well |

Two more problems have no single keyword and need reading.

The first is assistant prefill, where the request's last message is an assistant turn for the model to continue. Inspect every function that builds `messages`. If any path appends an assistant message at the end, Claude Haiku 5.5 returns an error; the list has to finish on a user turn.

The second is positional parsing. Look for an index such as `[0]` applied to a response's content blocks. On Claude Haiku 5.5 the first blocks can be `thinking` blocks even when the request said nothing about thinking, so pick blocks by their `type` field. While reading that code, note any feature that shows thinking to a user: the thinking text is omitted by default, and a summary arrives only if `thinking.display` is set to `"summarized"`.